**Q: To point the commerce-agents scheduled digest at my real store, I swap out `build_demo_agent`, right?**

Right. In Anthropic's commerce-agents repository, `build_demo_agent` is the function to replace inside `merchant-agent/managed-agents/scheduled-digest/run_morning_digest.py`. As shipped, the script runs one `MerchantAgent` turn without an operator over the retail example's mock merchant, asking what needs attention today. To have the digest cover your store instead of the mock one, replace `build_demo_agent` so that the script uses a `MerchantAgent` built over your own `MerchantBackend`. The scheduled-digest README names this function as the one to replace.